**Questions and answers: Replit and Anthropic on evals at Code with Claude**

**Which session covered Replit's evaluation work?**
It was titled "Evaluating and improving Replit Agent at scale" and was part of Anthropic's Code with Claude event in San Francisco. Its subject was evals, meaning tests that measure how a model or AI product performs.

**Who spoke?**
Replit's President & Head of AI, Michele Catasta, gave the session. Anthropic's Hannah Moran appeared with him.

**What is ViBench?**
ViBench is a benchmark for vibe coding, in which an AI generates an app. It comes from Catasta's team at Replit.

**What does ViBench score, and is it public?**
Its score reflects whether the app that was generated works. The benchmark is public.

**What supports Replit Agent besides the benchmark?**
An offline/online evaluation loop stands behind Replit Agent. Catasta covered this loop in the same session, alongside ViBench.

**What benefit is claimed for the loop?**
The description of the session says that the loop converts weeks of engineering work into overnight gains that compound. That wording is the description's own claim about Replit's process.

**What did Hannah Moran discuss?**
Moran spoke about what separates evals that have the look of rigor from evals that actually let teams adopt new models with confidence.

**Can the session still be watched?**
Anthropic's page for the session on claude.com offers a recording.